**Admin FAQ: Trusted Devices for Claude Code Remote Control on Team and Enterprise plans**

Trusted Devices, which an Owner turns on with **Require trusted devices**, makes members use an enrolled device and a recent sign-in before they view or steer Remote Control sessions (Claude Code sessions on their machines, reached from another device).

*A member on Chrome was never asked to enroll. Is the setting broken?*
Probably not. Chrome is one of the browsers able to link a sign-in to a key kept on the computer, a mechanism called Device Bound Session Credentials (DBSC). When claude.ai accepts the key, prompts to sign in or enroll might not appear while the browser continues to prove possession of it.

*Does the 18-hour sign-in limit still apply to that member?*
An accepted device-bound sign-in lets them continue past 18 hours with no presence confirmation. Be aware that the key doesn't reveal who is actually using the computer.

*Where do members audit their devices?*
They open claude.ai/settings/account and find **Trusted devices**, which gives the name, platform, and enrollment date of enrolled devices. A member can remove a device there. Its credential is revoked at once, and it can enroll again later.

*Do forgotten devices pile up?*
No. A credential that isn't renewed expires, so an unused device leaves the list automatically.

*A member lost a device and is locked out of Claude. What can an admin do?*
Use **Sign out everywhere** in the admin console. All of that member's sessions and enrolled devices are revoked, and the member then re-enrolls whichever devices remain in their hands.